A second opinion is worth most when a response is pure analysis or a recommendation, such as a design, architecture or risk question that changes no files. For that reason two system prompts for the Claude API's advisor tool (beta) tell the executor model to consult the stronger advisor before answering: the alternative Haiku coding block and the Opus checkpoint. Only the Opus checkpoint spells out that simple factual lookups and arithmetic are answered directly.